**Does `block_ms=None` end the loop?**

*I thought passing `block_ms=None` to the Claude Managed Agents work poller was how you get it to quit on an empty queue. A colleague says I also want `drain`. Aren't they redundant?*

They do different jobs. `block_ms=None` makes polling non-blocking, whereas `drain=True` is what ends the iteration once the queue is empty. A self-hosted worker woken by a webhook uses both. A typical Python call also sets `reclaim_older_than_ms=2000`; that option re-claims items leased to a dead worker.

```python
client.beta.environments.work.poller(
    environment_id=environment_id,
    environment_key=environment_key,
    block_ms=None,
    reclaim_older_than_ms=2000,
    drain=True,
    auto_stop=False,
)
```

When you do give `block_ms` a number, the accepted range is 1-999. `auto_stop=False` appears because `handle_item()`, which services each claimed item, force-stops the item itself.